An algorithm mismatch in Sign in with Claude (beta) is a difference between the `alg` value in an ID token's header and the algorithm a library or service expects. Comparing the two is how to diagnose a rejected token. When they differ, or when the app has no library, take the first of these that fits:

1. Set the library or service to ES256, if it expects RS256 but can verify ES256.
2. Switch the app to RS256, if it can't verify ES256.
3. Verify the signature by hand, if no library selects the key.